Marta builds an internal help assistant for a university library's staff. Two complaints keep arriving. Librarians cannot tell which policy document an answer was drawn from, and she suspects that sending Claude the whole policy collection for every question is more than each question needs.

In Claude Academy, the course "Give Claude the right context" has a module for this called "Answers that point to their sources". It contains two lessons. The first, "Show where Claude's answers about your documents come from", addresses the librarians' wish to trace an answer back to a document. The second, "Send Claude only the documents that match a user's question", addresses her habit of including everything. It is the second of the course's four modules.